A customer support manager wants to convince executives that a login issue deserves attention. His draft says it affects an exact number of people down to the last digit, with no explanation of where the figure came from.

For presenting opportunity sizing, the synthesize-research skill in Anthropic's product-management plugin gives four pieces of advice. Be transparent about assumptions and confidence levels. Show the math, as in its example: "Based on support ticket volume, approximately 2,000 users per month encounter this issue. Interview data suggests 60% of them consider it a significant blocker." Use ranges rather than false precision; its illustration is "This affects 1,500-2,500 users monthly" rather than "This affects 2,137 users monthly". Finally, compare opportunities against each other to create a relative ranking, not just absolute scores.

His revision would give a range, state its basis and rank the issue against other opportunities.